**The Cowork plugin our company distributed has a step I'd change. I figured that once it's installed I can edit it like my own skills. Right?**

No. Teammates can't edit a Claude Cowork plugin that was distributed through the organization's private marketplace, the admin-managed catalog of company-approved plugins. You can use it, and you can turn it off unless it was published as "Required," in which case it stays on.

Updates flow from whoever maintains the plugin, so take your suggestion to that person. A shared plugin should have one named owner who reviews changes, runs the evals after edits, and decides when to update it.